**When timesheet hours get rounded, and when they do not**

Whether clocked time is rounded before payroll depends on one condition: has the business owner stated a rounding policy? If so, the hours are rounded the way that policy says. If the owner has no policy, the hours are left entirely unrounded. Claude is directed to work this way by payroll-prep, one of the skills in the Small Business plugin that Anthropic publishes.